**When a settings 404 calls for your Anthropic representative**

Contacting your Anthropic representative is the right step once you have ruled out the ID as the reason a Claude Compliance API settings request fails. A known-good organization ID that still gets a 404 from `GET /v1/compliance/organizations/{organization_id}/settings` means the endpoint is not enabled for your parent organization. The 404 body alone will not show this, since an invalid UUID or an organization your key does not cover returns the same text. The way to establish that an ID is good is to check it against List organizations.